**How to Research and Project a Deal with the BiggerPockets Plugin for Claude**

The BiggerPockets plugin adds real estate content search and deal calculators to Claude. These steps move from connecting an account to viewing a long-range projection.

1. **Connect your account.** Sign in with your BiggerPockets account to link the plugin.

2. **Check what your membership covers.** Every BiggerPockets member can use content search. The deal calculators need either BiggerPockets Pro or a free Pro trial that is still active.

3. **Ask a question in natural language.** The search covers BiggerPockets' library of forum discussions and blog articles, so you can phrase a query as an ordinary question, such as one about fix-and-flip projects.

4. **Read the labels on each result.** The results combine semantic matches, which are based on meaning, with keyword matches, which are based on the words themselves. Every result carries four labels: source, title, link, and relevance score.

5. **Trace an answer to its origin.** Those labels let you follow any answer back to the original thread.

6. **Look further ahead if you have calculator access.** When you analyze a deal, you can request a multi-year projection. Projections are optional, and they show how the deal pencils out over a 30-year hold.